**Code review: conflict handling in a Claude Managed Agents client (Python)**

The function below decides whether a failed agent update on Claude Managed Agents (beta) was a conflict. Its arguments are the HTTP status code and the parsed JSON error body.

```python
def is_conflict(status, body):
    return "stale" in body["error"]["message"]
```

**Problem 1: it matches on wording.** The `message` text of an error can change, so a substring test may stop working without warning. A conflict must be recognized by HTTP status 409. That status comes with the type `conflict_error` and means the request clashes with the resource's present state. Updating an agent while passing an outdated `version` is one such case.

**Problem 2: nothing is logged for support.** Error bodies follow Anthropic's standard API format, with a top-level `type` of `"error"`, an `error` object holding `type` and `message`, and a `request_id`. That last value belongs in any issue raised with Anthropic, because it allows the request to be traced all the way through.

**Suggested revision:**

```python
def classify(status, body):
    print(status, body["error"]["type"], body["request_id"])
    if status == 409:
        return "conflict"
    if status == 429:
        return "rate_limited"
    if status == 529:
        return "overloaded"
    if status == 500:
        return "server_error"
    return "other"
```

The extra branches give the caller distinct paths. For 429 (`rate_limit_error`, too many requests), retry timing should come from the rate limit headers. For 529 (`overloaded_error`, a temporary overload), the caller should back off and retry. Status 500 (`api_error`) identifies an internal error on the server.